# Rollout Checklist: Four Claude Code Variables and Their Minimum Versions

Check the installed Claude Code version before distributing these environment variables to a team, since each has a minimum.

**v2.1.211 or later: `CLAUDE_CODE_FORWARD_SUBAGENT_TEXT`**
- A value of `1` puts subagent text and thinking blocks into `claude -p --output-format stream-json` output.
- It substitutes for `--forward-subagent-text` when the harness invoking `claude` can't pass that flag.
- Outside non-interactive mode with stream-json output, the flag causes an error exit. The variable is ignored there, so a process-wide setting doesn't break nested invocations.

**v2.1.273 or later: `CLAUDE_CODE_GATEWAY_HINT_HEADERS`**
- Gateway hint headers such as `x-claude-code-request-class` and `x-claude-code-compaction` go out by default on direct Anthropic API connections.
- Use `1` to send them through a custom proxy or to a third-party provider, for example Amazon Bedrock or Claude Platform on AWS.
- Use `0` to stop them on all connections, including direct ones.

**v2.1.290 or later: `CLAUDE_CODE_IDLE_COMPACT_MIN_TOKENS`**
- This is the context size, in tokens, at which idle compaction applies to a conversation. The default is `200000`, and anything under `100000` is raised to `100000`.
- Values that aren't positive whole numbers are ignored.
- Idle compaction is on by default for conversations that meet its conditions. Setting `idleCompaction` to `false` turns it off.

**v2.1.341 or later: `CLAUDE_CODE_GOOGLE_CREDENTIAL_HOSTS`**
- It names the non-Google hosts that Claude Code accepts in a Google Cloud credential file, as a comma-separated list of `host` or `host:port` entries.
- Only your company's token service should be added.
- Deliver it through the environment that starts Claude Code or through endpoint-managed settings.